**`-key-file -` and `-base-url` in `cma-server-admin`**

`-key-file -` makes the key commands of `cma-server-admin`, the self-hosted Claude Managed Agents admin CLI, take the server API key from a pipe. The key is echoed from `ANTHROPIC_API_KEY`. `-base-url` names the server's address. With a port-forward to the Kubernetes install running, that address is `http://127.0.0.1:8400`:

```bash
echo "$ANTHROPIC_API_KEY" | ./cma-server-admin list-keys \
  -base-url http://127.0.0.1:8400 -env env_01595EKxaaTTGwwY3kyXdtbs -key-file -
```

If the server is reachable at another address, pass that as `-base-url`, and no port-forward is needed.